A package published for a Model Context Protocol (MCP) server has to carry an ownership-verification marker before the MCP Registry, still in preview, accepts the server's listing. No single marker covers every package type. An npm package declares `mcpName` in `package.json`, a PyPI or NuGet package places an `mcp-name: <server-name>` line or HTML comment in its README, and other types follow their own mechanisms. Making sure the right marker is present is the remedy when `mcp-publisher publish` reports "Registry validation failed for package".